**Q: A teammate says `cache_control` is impossible with Go tools because the runner hides the result block. True?**

Half true. The Claude Go SDK's tool runner (beta) exposes no hook for modifying the outer `tool_result` block, the wrapper that carries a tool's output to Claude. Your handler does build the content blocks inside that wrapper, and those can carry `cache_control`, the metadata used for prompt caching. Set it on the text block you return:

```go
func(ctx context.Context, input SearchDocumentsInput) (anthropic.BetaToolResultBlockParamContentUnion, error) {
	return anthropic.BetaToolResultBlockParamContentUnion{
		OfText: &anthropic.BetaTextBlockParam{
			Text:         fmt.Sprintf("Found 3 documents matching: %s", input.Query),
			CacheControl: anthropic.NewBetaCacheControlEphemeralParam(),
		},
	}, nil
}
```

This handler is the function passed to `toolrunner.NewBetaToolFromJSONSchema`, and `SearchDocumentsInput` is your own input struct. The outer block's `cache_control` is not currently settable through the Go runner.